`CLAUDE_CODE_SKIP_MANTLE_AUTH` and `CLAUDE_CODE_SKIP_VERTEX_AUTH` are two Claude Code environment variables that each switch off one cloud provider's authentication step. The first skips AWS authentication for Amazon Bedrock Mantle. The second skips Google authentication for Google Cloud's Agent Platform. A typical reason to set either one is that Claude Code's requests pass through an LLM gateway. Each variable covers only its own provider, so a Mantle setup uses the `MANTLE` variable and an Agent Platform setup uses the `VERTEX` variable.